Workspace best practices on Claude Platform consist of five steps for managing the workspaces that divide an organization's API usage:

1. Plan the structure before creating workspaces, with billing, access control and usage tracking needs in mind.
2. Choose names that show purpose, such as "Production - Customer Chatbot" or "Dev - Internal Tools".
3. Configure spend and rate limits to prevent unexpected costs and distribute resources fairly.
4. Review workspace membership periodically so that only appropriate users have access.
5. Track workspace-level consumption with the Usage and Cost Analytics API.